The build pipeline for a legal-research search product injects `ANTHROPIC_API_KEY` into every job so that tests can call Claude. A new job updates the permitted network ranges of the company's Claude Console organization. Its author supplies an access token in `ANTHROPIC_AUTH_TOKEN`, yet the requests go out with the test key.

This follows from how credentials are picked for the IP allowlist endpoints of the Claude Admin API (beta). The Anthropic SDK and the `ant` CLI read a token from `ANTHROPIC_AUTH_TOKEN` or a key from `ANTHROPIC_API_KEY`. When both variables are set, they send the key.

Replacing the list in a Claude Console organization calls for an access token, so the job must unset the key before it runs:

```bash
unset ANTHROPIC_API_KEY
```

With only `ANTHROPIC_AUTH_TOKEN` left, `anthropic.Anthropic()` in the Python SDK sends the token.